The head of a site reliability team is sketching what knowledge an automated release assistant should claim. To compare notes, he opens the advanced plugin example in the plugin-structure skill, which belongs to the plugin-dev plugin in Anthropic's claude-plugins-official repository. The example deployment-orchestrator agent there has an Expertise heading with five areas:

- Deployment strategies: blue-green, canary and rolling updates.
- Dependency management: service startup ordering and dependency injection.
- Health monitoring: service health checks and metric validation.
- Rollback automation: automatic rollback on failure detection.
- Approval workflows: multi-stage approval processes.

Each area pairs a bold label with the specific techniques under it, for example `- **Rollback automation**: Automatic rollback on failure detection`. That gives him a checklist of five topics and a format for stating them in his own agent's Markdown body.